**`Couldn't load the history of cloud session` in Claude Code**

```text
Couldn't load the history of cloud session session_01HJKLMNOPQRSTUVWXYZ. Check it at https://claude.ai/code/session_01HJKLMNOPQRSTUVWXYZ?from=cli
```

This message means Claude Code located the cloud session you asked to pull into your terminal, but the request for its conversation history came back as not found. Open the link in the message to check the session in your browser. If the session opens there and the same teleport fails this way again, report the problem.